Tomás maintains two Claude Code plugins for a robotics club. Marking each release in git by hand has led to version mix-ups. A club member also reports that one plugin stopped updating, and neither of them can see why.

Claude Code 2.1.118 brought help on both fronts. The first is a command that creates release git tags for plugins, with version validation:

```bash
claude plugin tag
```

The second is visibility into skipped updates. When auto-update skips a plugin because of another plugin's version constraint, the skip appears in two places: the `/doctor` command and the Errors tab of `/plugin`.

Tomás now tags releases with `claude plugin tag`. He asks the club member to open `/doctor` or the `/plugin` Errors tab, where a skip caused by another plugin's constraint would be shown.